A vendor's application link opens the Verification Portal, Anthropic's site for applying to programs. A software vendor whose product uses Claude gives this link to a customer company that it has asked to apply for zero data retention or Enterprise Frontier Safeguards (EFS, in beta). The link is short-lived: it lasts about an hour. Because of that limit, the applicant asks the vendor for a new link at the point when they are ready to apply.